**Q: In a Claude Enterprise smart report, can I have Claude check the same thing in every session and tally the results? For example, whether the session produced a customer-facing document.**

Yes, that is a custom insight: a question Claude answers for every analyzed session, with the report counting the answers. Add one while creating the report:

1. Under **Your custom insights**, click "Add custom insight."
2. Enter a name, such as "Customer-facing output."
3. Under **What should Claude look for in each session?**, describe what Claude should check.
4. Under **Answer**, select "Categories," "Yes or no," or "Scale." Your example suits "Yes or no."
5. Click "Save."

In the finished report, each answer shows its share of sessions and spend. Custom questions on restricted topics, such as health or union activity, aren't allowed.